**Vertex AI credential handling in Claude Code 2.1.228**

Vertex AI credential handling was improved in Claude Code 2.1.228, released August 11, 2026. The change affected what happens when Google Cloud credentials are expired or missing. Claude Code began failing within seconds in those two cases. Before this version, it kept retrying for minutes.